# Running Claude Code on a cloud provider, with and without the Claude apps gateway

Organizations can run Claude Code on Amazon Bedrock, Google Cloud, or Microsoft Foundry. To manage such deployments, Anthropic offers the Claude apps gateway, a control plane (a central management layer) that the organization hosts itself. According to Anthropic, the gateway replaces three things: a cloud credential for every developer, settings pushed to every laptop, and separate tooling to see who spent what.

The table sets each replaced item beside the gateway capability that concerns the same area.

| Area | What the gateway replaces | What the gateway provides |
|---|---|---|
| Signing in | A cloud credential for every developer | Corporate SSO (single sign-on) login |
| Configuration | Settings pushed to every laptop | Centrally enforced policy |
| Spending | Separate tooling to see who spent what | Per-user cost attribution |

A fourth capability, role-based access, completes the list of what the gateway offers for Claude Code deployments.

Two of the replaced items are repeated across a team: one credential per developer and one settings push per laptop. The third is an extra tool kept alongside the deployment to answer questions about spending.

Staff changes go through the organization's identity provider, the system that holds its user accounts and handles sign-in. With the gateway in place, a developer is onboarded by being added to the identity provider and offboarded by being removed from it.